`thinking: {"type": "disabled"}` is rejected by Claude Opus 5.6 with a 400 error, and no effort level avoids it, from `low` through `max`. Adaptive thinking is always on for this model. Code that ran with thinking off on an earlier model should omit the `thinking` field entirely (`Thinking` in the C# and Go SDKs), as this Python call does:

```python
client = anthropic.Anthropic()

response = client.messages.create(
    model="claude-opus-5-6",
    max_tokens=4096,
    messages=[{"role": "user", "content": "Review this design"}],
    output_config={"effort": "medium"},
)
```